A freelance translator wants to fold a Claude feature into her daily routine for client work, but it carries a label suggesting it isn't finished. She asks whether it is too experimental to lean on every day.

The label she sees is beta, and in Claude that is the more mature of the two pre-release labels. Beta features are further along in development than research preview features, and Anthropic describes them as stable enough for regular use. Her daily routine is a reasonable fit. The caveat is that Anthropic is still refining how beta features work, guided by what it learns from the people using them. She can use the feature regularly while expecting that some of its details may be adjusted before it becomes generally available, if it does.